A response of `{"status":"ok"}` over HTTPS from outside the cluster tells you that requests are passing through your TLS load balancer or ingress to the self-hosted Claude Managed Agents server. That front end is required before external clients connect, because the server itself only speaks plain HTTP on port 8400 while application requests include the server API key. Terminate TLS ahead of the `cma-server` Service, then request the health path:

```bash
curl -s https://<host>/cma-server/healthz
```